**Q: So here's my worry. Our laptops have AWS credentials for staging and production, and people forget which is loaded. If someone runs Terraform against Claude with the wrong ones, does it just go ahead?**

It halts. With `platform = "aws"` (Claude Platform on AWS) or `platform = "bedrock"` (Claude Managed Agents on Amazon Bedrock), the Anthropic Terraform provider compares the account that owns the credentials with `aws_account_id` and stops on a mismatch.

The credentials it checks are the ones it signs requests with. They come from the default AWS credential provider chain, or from a named AWS profile if you set `aws_profile`. Naming the profile removes the guesswork about what is loaded:

```hcl
provider "anthropic" {
  platform       = "aws"
  aws_region     = "us-west-2"
  aws_account_id = "123456789012"
  workspace_id   = "wrkspc_01AbCdEf23GhIj"
  aws_profile    = "staging"
}
```